**MCP Inspector command-line mode**

The MCP Inspector's command-line mode runs from a terminal against a running MCP server, as a check before connecting that server to Claude. This command lists the tools that the server advertises, with `http://localhost:3000/mcp` replaced by the server's own URL:

```bash
npx @modelcontextprotocol/inspector --cli http://localhost:3000/mcp --transport http --method tools/list
```

To call one of the tools, change `--method` to `tools/call` and add the `--tool-name` and `--tool-arg` options.